A second Claude model belongs in a workload only when the score-versus-spend curve from effort baselining reveals a shortfall that changing effort does not fix. In that case, add the suitable multimodel strategy and put it through the same test suite again. Whichever configuration wins then shadows part of live traffic ahead of the switch, and the suite continues to run after it. This sequence completes Anthropic's four-step workload measurement method.